**Briefing for the owner of a KMS key used with Enterprise Frontier Safeguards**

Your colleagues plan to encrypt a workspace's data with a key that you manage. In Enterprise Frontier Safeguards (EFS, in beta) on Claude Platform on AWS, this is a customer-managed key: an AWS KMS key created in the workspace's region and registered with Anthropic. It is optional, attaching it is permanent, and it turns off some features. Three points concern you directly.

**The person attaching the key needs permissions on it.** The IAM principal that performs setup needs the KMS permissions for your key. These come on top of its other setup permissions, such as `RegisterKey`, `ListKeys` and `GetKey`.

**Call counts won't match request counts.** Once the key takes effect, AWS CloudTrail shows `Encrypt` or `Decrypt` calls on it. CloudTrail doesn't show a call for each request, so lining up the workspace's requests against key events one by one isn't a valid test.

**Outside calls should share one identity.** The key policy allows the AWS service principal `aws-external-anthropic.amazonaws.com`. Set aside the calls made by your own team. In every remaining call, this field should hold this value:

```
userIdentity.invokedBy: aws-external-anthropic.amazonaws.com
```

If you find another caller on the key, contact your Anthropic account team.